A junior designer watches a run of heat sink housings and sees one version fail to build at the far end of the thickness range. He assumes something is broken and that the whole run is lost.

The design-space-explore skill in Anthropic's Claude for Manufacturing plugin treats such regeneration failures as normal, not as bugs. Regeneration is the rebuild of a CAD model after its parameters change. Geometry that self-intersects, or a feature that fails to rebuild, happens routinely at range extremes. Two typical cases are a wall thin enough to intersect a rib and a fillet radius too large for the available edge length.

A failure of this kind does not abort the batch. The skill has Claude record the variant as `status: regeneration_failed` and continue with the remaining confirmed parameter sets.